Finance users who want to analyze performance, model scenarios and carry decisions into action from inside Claude need their financial context available there. For teams whose data lives in Cube, the Claude marketplace on claude.com has an entry for this purpose, called Cube Software. According to that entry, each request made through it is subject to the Cube permissions the user already holds.